Join, start, audio, video and share are the five areas that regression tests should cover in a Zoom Meeting SDK integration built on Electron, and the tests should target callbacks and error codes. The exact wording of the advice is "Run callback/error-code regression tests for join/start/audio/video/share." It is the fourth and last step of the strategy for controlling dependency drift on the Version Drift troubleshooting page of the partner-built Zoom plugin for Claude, in anthropics/knowledge-work-plugins on GitHub.